**Our OpenTelemetry destination has request headers configured. With CMEK enabled, whose key encrypts those settings?**

Anthropic's key. On Claude Platform, OpenTelemetry destination settings aren't encrypted with your key under customer-managed encryption keys (CMEK). That applies to the destination's name, its endpoint URLs and its request headers.

Request header values have an additional property: they are write-only and never returned in API responses. After you set a header value, the API won't give it back to you, so keep your own record of any value that you will need again. The telemetry network traffic itself is also kept under Anthropic's key.